**Migration note: from Claude Opus 5.5 to a model that strips earlier thinking**

Teams that built a cached, multi-turn application on Claude Opus 5.5 are used to a model that keeps thinking blocks from all earlier turns. Before pointing new conversations at a different model on the Claude API, check whether it belongs to the group that by default keeps only the turn in progress:

* Claude Haiku 4.5
* Claude Sonnet 4.5, Claude Opus 4.1, Claude Opus 4, and Claude Sonnet 4, on platforms that still serve them

**What changes.** On these five models, your request log stops being an exact picture of what is processed. Once a user message that isn't a tool result is sent, the thinking blocks in earlier assistant messages are left out, and the API proceeds as if they had never been included.

**What stays.** Only thinking blocks are taken out. User and assistant messages remain in their original order, and `tool_use`, `tool_result`, text content, and cache breakpoints hold their positions. You don't need to remove any blocks yourself, because the model sets which ones stay in the context.

**Effect on prompt caching.** The earliest thinking block in the history marks where the messages cache begins to miss. A block near the top of the conversation therefore puts nearly all of the message history past the miss point. Cached tools and the system prompt are kept.

**Effect on context and billing.** Stripped thinking from earlier turns uses no context window and isn't billed. On Claude Opus 5.5, thinking from earlier turns occupies the window and is billed as input.

**If the default doesn't suit you.** Thinking block clearing changes the behavior in either direction.